**Prompt suggestions in Claude Code**

Prompt suggestions offer you a next prompt in Claude Code. While the feature is on, Claude Code sends a short request to the model your session is using after Claude responds. That request reuses the conversation's prompt cache, so it consists mostly of cache reads plus a few output tokens. Claude Code skips it while your account is close to or at its usage limit. Turning prompt suggestions off stops the requests.